**Q: Legacy ZDR linked workspace. Which Admin API setting flips it to Enterprise Frontier Safeguards in place?**

There isn't one to flip: you can't turn on Enterprise Frontier Safeguards (EFS) for a linked workspace that is on Legacy zero data retention (Legacy ZDR). A linked workspace is a workspace on Claude Platform that is tied to one customer's user profile.

The route for this customer has two parts. Create a new linked workspace for them, then move their traffic over to it. If the customer uses a key, hold back every request to the new workspace, test requests included, until that key is attached.

Turning on EFS in an existing linked workspace through the Admin API applies only to workspaces that are not on Legacy ZDR.